**How to Show Live Output from `claude-opus-5-6` in a C# Console App**

These steps print a Claude API reply piece by piece with the C# SDK and keep the completed `Message`. They assume that `client` is an SDK client the app has already created.

**1. Add the `using` directives.** Three namespaces are imported for this pattern:

```csharp
using Anthropic;
using Anthropic.Helpers;
using Anthropic.Models.Messages;
```

**2. Describe the request.** A `MessageCreateParams` object holds the model, the token limit and the conversation:

```csharp
var parameters = new MessageCreateParams
{
    Model = "claude-opus-5-6",
    MaxTokens = 64000,
    Messages = [new UserMessageParam { Content = "Write a haiku" }]
};
```

**3. Create the aggregator before the loop.** An aggregator collects stream events as they are read so that the whole message is available later.

```csharp
var aggregator = new MessageContentAggregator();
```

**4. Open the stream and read it once.** `CreateStreaming` starts the request, and `await foreach` delivers each `RawMessageStreamEvent`. Inside the loop, the event is first tested for a content block delta, and that delta is then tested for text.

```csharp
await foreach (RawMessageStreamEvent streamEvent in client.Messages.CreateStreaming(parameters).CollectAsync(aggregator))
{
    if (streamEvent.TryPickContentBlockDelta(out var delta) &&
        delta.Delta.TryPickText(out var text))
    {
        Console.Write(text.Text);
    }
}
```

**5. Take the result after the loop.**

```csharp
Message message = aggregator.Message();
```

Adding a call to `.Aggregate()` at step 5 would be a mistake. It would go over the stream again, and in this SDK a further pass means a further request to the API.